**Excel workbooks of feedback from Claude**

An Excel workbook is one of the outputs that the Claude app can create from user feedback, with the comments organized by theme. The prompt can specify how the file is built. It can ask for filters that make it easy to dig into specific issues, a record of where each piece of feedback came from (Intercom, an NPS or Net Promoter Score survey, or an interview), professional formatting and frozen headers.